**Before I spend a sprint building a history shrinker for Claude Haiku 5.5: is there something built in that I should try first?**

Yes, two things: server-side compaction and context editing. Claude Haiku 5.5 uses preserved thinking, where the Claude API checks replayed `thinking` blocks against the conversation as you sent it. Rewriting old turns in your own code invalidates the thinking after the edit, while the API's threshold compaction and context editing don't count as edits.

Server-side compaction summarizes the conversation, and its `instructions` parameter takes your own summarization prompt if you want control over what the summary keeps. With custom `instructions`, threshold compaction summarizes without the earlier thinking. Context editing clears old material such as tool results or thinking. Consider client-side compaction only after these two.